A developer at a furniture retailer runs a shopping assistant on Claude. She wants full conversation text in the traces from her staging service while she tunes prompts, but only timings and token counts from the production service, and she assumes one global switch governs both.

OpenTelemetry tracing for the Claude API handles this with content modes. A content mode decides whether spans, the individual steps recorded in a trace, include model prompts and responses. The setting isn't global: every destination has its own, and so does every Anthropic SDK client. She picks a destination's mode when she adds that destination, and a client's mode when she configures the SDK.

The staging SDK client can therefore use Full content (`content` in the SDK), and the production client can stay on Metadata only (`metadata_only`), which is the default.